**Q: I edited one of the Windows scripts in claude-for-msft-365-install, but I only have a Mac. Am I right that I can't call it tested yet?**

Correct. The plugin's `verify` skill tells Claude never to claim that the `.ps1` scripts work without running them on Windows. Its reasoning is that macOS has no PowerShell, so a `.ps1` change checked only there is unverified.

The skill says to run the script on a real Windows host against Windows PowerShell 5.1, and always to include a parse check before any behavioural checks. Parsing comes first because a file can be perfectly fine on macOS and still fail to parse outright on Windows.